# Orientation briefing for SDK and documentation contributors: MCP Tasks and Events

The Model Context Protocol (MCP) Tasks and Events Working Group (WG) has work in scope beyond drafting proposals. This briefing lists that work, the repositories and the people.

**Reference implementations.** These are SDK components that demonstrate two behaviors. On the server side they show server-initiated notifications, and on the client side they show callback handling.

**Documentation.** The group's scope includes the Tasks specification. It also includes specification sections that cover event-driven patterns and give migration guidance to those moving away from polling-based approaches.

**Repositories.** Three GitHub repositories under the `modelcontextprotocol` organization are associated with the group. The Tasks extension lives in `modelcontextprotocol/ext-tasks`, and the Events extension lives in `modelcontextprotocol/ext-events`. The third, `modelcontextprotocol/experimental-ext-triggers-events`, is the incubation repository and should not be confused with the Events extension repository.

**Leads.** Four people lead the group, and the term of each is listed as initial:

| Lead | Organization | GitHub |
| - | - | - |
| Clare Liguori | Amazon Web Services | @clareliguori |
| Peter Alexander | none listed | @poita |
| Luca Chang | Amazon Web Services | @LucaButBoring |
| Caitie McCaffrey | Microsoft | @CaitieM20 |

An SDK maintainer who wants to demonstrate client-side callback handling is doing reference implementation work, while a writer explaining how to leave polling behind is doing documentation work. Both efforts fall within the WG's scope.